**Q: I've been round the revise-and-retest cycle on my Agent Skill several times now and could honestly go on forever. How do I know when to call it done?**

Any one of three conditions is a reason to stop the Agent Skill eval loop:

- You are satisfied with the results.
- Human feedback is consistently empty. Reviewers leave a test case's comment empty when the output looked fine, so this means that they have stopped finding problems.
- You no longer see meaningful improvement from one iteration to the next, where an iteration is one full pass of revising the skill, rerunning the test cases, grading, aggregating and reviewing.